When a Claude user wants only a few named people to read a conversation, the right tool is an email invite, which Claude calls sharing a chat with specific people. Nobody beyond the invited addresses gets in, and this private method is how chat sharing on claude.ai works by default. If the goal is instead for anyone holding the link to see the conversation, the user needs a public link, a separate option that Team and Enterprise plans don't offer.